`run_analysis` is the tool to which the `performance-insights` skill in Anthropic's anthropics/commerce-agents repository sends questions needing arithmetic over whole series or many listings, provided the tool is present. The skill's examples are how closely two metrics track each other, a segment's share week by week, and a ranking on a ratio. Once the tool has returned, the merchant agent is told to quote its findings rather than recompute them.